**Q: The initiating-coverage skill produces a Word report and an Excel model. How closely do their numbers have to agree, and how is that tested?**

A: They must agree exactly. The skill's quality checklist, found in the equity-research plugin of Anthropic's anthropics/financial-services repository, labels cross-file consistency critical and states: "Numbers must match EXACTLY between DOCX and XLS". Six things are checked across the two files: revenue numbers, EPS (earnings per share) numbers, margin percentages, valuation numbers, the price target and all projected years. The stated verification method is to spot check 10-15 key numbers between the DOCX report and the XLS model.